`new GuzzleHttp\Client(['stream' => true])` builds the streaming transporter, the HTTP client that the Claude PHP SDK needs for a Claude Managed Agents event stream. It is required again when the stream is reopened on a reconnect, where it is handed to `streamStream()` through `requestOptions`. Without it the call falls to PHP's default buffered PSR-18 client, which never returns because the event stream is open-ended. Other SDK calls stay on the default client.

```php
$streamingClient = new GuzzleHttp\Client(['stream' => true]);

$stream = $client->beta->sessions->events->streamStream(
    $session->id,
    requestOptions: ['transporter' => $streamingClient],
);
```